Ravi had a trick for big jobs in Claude Code: he dropped the word "workflow" into his prompt and a dynamic workflow run would start. After an update the word does nothing special, and he assumes that the feature was removed.

Only the keyword changed. Claude Code 2.1.160 (June 2, 2026) renamed the dynamic-workflow trigger keyword from `workflow` to `ultracode`. Since then, the word "workflow" no longer triggers a run. The trigger keyword is highlighted in violet in the prompt input.

Ravi has two ways forward. He can type `ultracode` in his prompt and watch for the violet highlight:

```
ultracode migrate the test suite to the new fixtures
```

He can also skip the keyword, because asking for a workflow in his own words still works.